A museum kiosk guide primes its long exhibit prompt when the machine boots at nine. Visitors often don't walk up until half an hour later, and then the first answer is slow again.

The boot call is a Claude API cache pre-warm, a `max_tokens: 0` request that writes the prompt cache in advance. Entries written this way follow the normal TTL (time to live), so by half past nine a default entry has expired. There are two fixes. One is to repeat the pre-warm at least every 5 minutes, which keeps the default cache alive. The other is to use the 1-hour TTL by setting `ttl: "1h"`, and re-warm less often.

A schedule is needed only when gaps in traffic exceed the TTL. During a busy afternoon with requests arriving more often than every 5 minutes, real visitors keep the cache warm, and an extra warm call is just another write.